While moving a catering company's back office from Python to Node, a developer reaches the script that prints failed launches of the event-prep agent and wonders whether the call can be copied as is. The resource name changes between languages. In Claude Managed Agents (beta, `managed-agents-2026-04-01`), deployment runs, the records of each trigger attempt of a scheduled deployment, live at `client.beta.deployment_runs` in the Python SDK and at `client.beta.deploymentRuns` in the TypeScript SDK. In both, `list` takes `deployment_id` and an optional `has_error` filter that returns failures only; omitting the filter returns all runs.

```python
for run in client.beta.deployment_runs.list(deployment_id=deployment.id, has_error=True):
    print(run.created_at, run.error.type, run.error.message)
```

```typescript
for await (const run of client.beta.deploymentRuns.list({
  deployment_id: deployment.id,
  has_error: true,
})) {
  console.log(run.created_at, run.error?.type, run.error?.message);
}
```

The parameter names stay in snake_case in the TypeScript call.